The federal table in the plausibility bands of Anthropic's Claude for Law School Clinics plugin is always loaded alongside the table for any state. Plausibility bands are typical time ranges for deadline types. In the Illinois file, `legal-clinic/references/plausibility-bands/IL.md`, the two tables are in different states of completion: the federal rows already contain typical ranges, while the Illinois rows are `[FILL IN]` placeholders.